The setup guide for a tenant-maintenance portal needs one line that a new hire can paste into a terminal to get a reply from Claude over US routing, without writing a program.

The `ant` CLI fits, because a single command sends a message through Amazon Bedrock's `bedrock-runtime` endpoint:

```bash
ANTHROPIC_BEDROCK_REGION=us-west-2 ant messages create \
  --model us.anthropic.claude-opus-5-6 \
  --max-tokens 1024 \
  --message '{role: user, content: "Hello, world"}'
```

`ANTHROPIC_BEDROCK_REGION` names the AWS region. The `us.` prefix in `--model` selects the US regional endpoint (CRIS), which routes traffic through US regions, and `us-west-2` is a region that the prefix covers. `--max-tokens` is set to 1024, and `--message` carries the user turn. Swapping in a model numbered 4.6 or lower needs care: on Bedrock those models need an earlier API version than `2026-10-21`, and sending it can return a 400 error.